**RFC 8785 in leaf construction**

RFC 8785, the JSON Canonicalization Scheme, governs how event fields are serialized into a leaf entry, the record of one event in the Access Transparency transparency log (beta, Compliance API). The field values come from the event exactly as the Activity Feed serves it, limited to the fields of the chosen leaf version. The resulting JSON has sorted object keys, minimal string escaping, no insignificant whitespace, and no numbers anywhere. A single schema-version byte goes ahead of its UTF-8 bytes to complete the entry.

```text
entry = version byte || UTF-8 bytes of the RFC 8785 JSON
```